Is it right that Mercado Libre was an early Claude Code user and now has over 20,000 developers on it?

Yes, on both counts. Mercado Libre, the Latin American e-commerce and financial technology company, became one of the earliest adopters of Claude Code in 2025. By the time Anthropic published its customer case study on the company, more than 23,000 developers across Mercado Libre's organization were using Claude Code. The company had rolled it out across its engineering organization.